Late in a rollback, an engineer at a travel-booking startup sees a contradiction. The team's itinerary agents run on self-hosted Claude Managed Agents on Kubernetes, the database backup has been swapped in, and the servers show as ready. Yet this command reports failure:

```bash
helm upgrade cma-server kubernetes/server/chart --namespace cma-server -f cma-server-values.yaml --wait
```

The thing to check is the dispatcher's environment key. The dispatcher is the component that manages sandboxes, and its key might be newer than the backup. A restore returns environment keys to their state at backup time, so any key created afterward is gone from the restored database.

When the server-chart upgrade fails during a restore although the servers are ready, the engineer therefore looks at that key and asks whether it was created after the backup was taken.